Moving a GitHub repository between write access and read-only access in a Claude Tag Bundle calls for a request that carries both repository lists. To drop a repository from write access down to read-only, for instance, the caller sends the write-access list and the read-only list together. The beta Claude API endpoint with this requirement is Update Bundle Repositories, which replaces the repositories that a Bundle grants Claude access to.